**Q: My JWT library just trusts whatever `alg` the token declares. OK for Claude Managed Agents workload authorization grants?**

No, you need to constrain it. For these grants (beta JWTs that Anthropic sends to your token endpoint to identify an agent in Claude Managed Agents), select the issuer's key that the header's `kid` identifies and verify the signature with it. The `alg` in the grant has to equal the `alg` of that key, which is currently `ES256`. Never accept `none`, and never accept an HMAC algorithm. A decoded header looks like this:

```json
{
  "alg": "ES256",
  "typ": "oauth-wag+jwt",
  "kid": "key-..."
}
```

Compare against the key's own `alg` value and reject any grant that differs.